The containers for a restaurant-ordering assistant share a base image that sets `ANTHROPIC_API_KEY`. Each container serves one restaurant chain, and the developer wants certainty about which credential leaves the process.

With Linked billing, in the Claude Platform OAuth beta, each linked customer has an OAuth access token that can bill only that customer. How the token reaches the Anthropic SDK matters. An SDK client that is given the customer's access token when it is built sends only that token, even if `ANTHROPIC_API_KEY` is set in the process. A client that instead reads the token from the `ANTHROPIC_AUTH_TOKEN` environment variable sends the key in place of it.

So the developer passes the chain's access token as the client's authentication token at construction. Unsetting `ANTHROPIC_API_KEY` in these containers is still advised, since other clients there, such as the `ant` CLI, would send the key.